`run_velocity_analysis`, the RNA velocity pipeline function in the veloVI reference of the scvi-tools skill (Anthropic's bio-research plugin), begins with two scVelo preprocessing steps. It filters and normalizes the counts, then computes moments, which some visualizations need. Next it registers the spliced and unspliced layers through `setup_anndata`, builds a `VELOVI` model and trains it with early stopping turned on.

```python
scv.pp.filter_and_normalize(
    adata,
    min_shared_counts=20,
    n_top_genes=n_top_genes
)
scv.pp.moments(adata, n_pcs=30, n_neighbors=30)

scvi.model.VELOVI.setup_anndata(
    adata,
    spliced_layer=spliced_layer,
    unspliced_layer=unspliced_layer
)

model = scvi.model.VELOVI(adata)
model.train(max_epochs=max_epochs, early_stopping=True)
```